Three levels of access can be given to a customer's staff on an Enterprise Frontier Safeguards (EFS) bucket, all without touching the stack:

- Read current transcripts and review files: `s3:GetObject` on those folders, `s3:ListBucket` restricted by `s3:prefix`, and `kms:Decrypt`.
- See past versions: also `s3:GetObjectVersion` and `s3:ListBucketVersions`, equally restricted.
- Submit responses: also `s3:PutObject` on `review-responses/*`, with `kms:GenerateDataKey` and `kms:Decrypt`.

Responses must use the bucket's default encryption, or Anthropic cannot read them. Since retained data shares the KMS key, S3 grants must stop at those folders. All of this goes in the users' IAM policies.